**Anatomy of a Resumable Messages pause**

A response that Resumable Messages (Claude API, beta) has paused splits its information across three fields. `content` lists the blocks that are complete, for example a finished `thinking` block. `incomplete_content` has the output that was cut short, such as an `incomplete_text` item. `stop_details.resumption` has the type `available` and carries the resumption token. That token stands for the incomplete block when the turn continues in a later request.